Among plugin components, skills are usually the most useful kind for people doing knowledge work in the Claude Cowork desktop app. Agents turn up uncommonly in that setting and hooks only rarely, even though the schema behind all of them is the same one that Claude Code's plugin system uses. This assessment appears in create-cowork-plugin, a skill in Anthropic's anthropics/knowledge-work-plugins repository.